Lars is a new project manager at a construction firm. His predecessor ran the early planning meetings for the job he inherited, and Lars wonders whether connecting the team's meeting notes app to Claude would let him ask about those sessions too.

The app is Granola, an AI notepad for meetings, and its plugin listing in the Claude Marketplace sets the boundary in one sentence: "Claude only sees notes you can already access in Granola."

Adding the plugin therefore does not widen what Lars can reach. If the planning notes are accessible to him in Granola, Claude can see them through the plugin; if they are not, Claude cannot. His practical test is to look for those notes in Granola himself. Separately, transcripts and full meeting history need a Business or Enterprise plan.